**Q: I ran `make demo` in claude-quickstarts `openshell-policy/` and api.github.com was rejected as `outside_ceiling`. I assume that's intended?**

Correct, that rejection is the demo working: the host falls outside the ceiling, the signed boundary that policies must stay inside. It appears twice at most, because the breaker stops a session at three. The run also shows example.com approved and then promoted, a second session that needs no proposal, and a shrink dry run. To review every decision, use `make status` or read `state/ledger.jsonl`. You may see ledger entries with code `gateway_draft` as well. OpenShell drafts a rule for each denied connection, and those drafts are rejected unread and do not count toward the breaker.